Rosa is building an internal coding assistant in Python. She has used Claude Code in her terminal for months and wants her script to give Claude the same standard toolbox, but she has been typing out tool names by hand and suspects she has missed some.

The Python Agent SDK (`claude-agent-sdk`) handles this through the `tools` field of `ClaudeAgentOptions`, the dataclass that configures Claude Code queries. The field has the type `list[str] | ToolsPreset | None` and defaults to `None`. A list of strings names tools individually, while the preset dictionary selects Claude Code's default tools:

```python
from claude_agent_sdk import ClaudeAgentOptions

options = ClaudeAgentOptions(
    tools={"type": "preset", "preset": "claude_code"},
)
```

Rosa passes `options` to `query()` or `ClaudeSDKClient` and deletes her handwritten list.